**One of the Docker Compose commands that prepare a new self-hosted Claude Managed Agents release failed. Do I redo the whole batch or just that one? I've already edited the new `.env`.**

Save those edits first, because the preparation commands overwrite the new `.env` and `compose.config.yaml` on every run. Retry in the same terminal.

If `tar` failed, fix the cause and rerun every command.

If `keep-names.sh` or `cp` failed, follow the error's instructions, and add database or volume names to the old `.env` only when the error asks for them. Then rerun just those two commands from the old Compose directory. Leave `tar` out in that case, since extracting the archive again would wipe any fix you made to the new `docker-compose.yml`.